A cautious backend engineer starts drafting an approval step for every shell command his workshop agent might run, and he also wonders how the same scripting approach would look with a local shell. He is following StockPilot, Anthropic's Code with Claude 2026 workshop.

The workshop's README says the approval step isn't needed. The agent runs in a Claude Managed Agents sandbox, an isolated per-session container with no access to his machine, and the README calls that "the production-grade boundary; you don't need to gate Bash calls yourself." For his second question, the README points to Programmatic Tool Calling as the local-Bash equivalent of the F1 pattern. F1 is the daily low-stock sweep, where the agent uses Bash over CSVs, and the measured result went from 102 tool calls to 3 scripts.